A robotics hobbyist named Elke has a Python script that asks an agent to fix up her firmware test files. It used to call `query(prompt=...)` with no options at all. After migrating to the new package, she wants the agent to start from Claude Code's own instructions again, as it did before the upgrade.

In the Python Claude Agent SDK she has to ask for that. Version 0.1.0 switched the default to a minimal system prompt, while v0.0.x (the Claude Code SDK) used Claude Code's system prompt by default. She passes a dictionary naming the `claude_code` preset as `system_prompt` on `ClaudeAgentOptions`:

```python
from claude_agent_sdk import query, ClaudeAgentOptions
import asyncio


async def main():
    async for message in query(
        prompt="Hello",
        options=ClaudeAgentOptions(
            system_prompt={"type": "preset", "preset": "claude_code"}
        ),
    ):
        print(message)


asyncio.run(main())
```

Without that option, the minimal prompt applies.